PwC's Claude Native Cybersecurity offering addresses two problems that CISOs raise together: getting AI safely into production and modernizing the cyber function itself. As Anthropic described it on May 21, 2026, it has two parts. Secure AI Adoption moves enterprises from sandbox to production in weeks rather than quarters, with deployment, governance, and audit evidence for the CISO and CRO. Scaled Frontier Defense integrates agentic reasoning powered by Claude Opus into existing vulnerability management, detection, security engineering, and GRC workflows, enabling autonomous execution within defined guardrails and auditability.